Between service calls, an HVAC contractor named Joelle has about a minute to catch up on yesterday's half-hour sales conversation. She will never reread the full transcript.

The crm-autopilot skill in Anthropic's small-business plugin has Claude write call summaries in three to five lines during standing mode, its scheduled CRM sweep. The reasoning is that the transcript stays available, but the summary is what gets read. Everything in it should either change what the owner does next or explain why the deal might not close. The skill's example:

```
Call summary — Ridgeline, Jul 27, 34 min

Dana confirmed all six buildings, wants one plan not per-building. Budget
signal: "we paid around 8 last time" (that was 2 units, not 6).

Objection, her words: "the part I can't sell upstairs is another vendor
changeover — last one was a mess."

Next step: Ray sends the proposal by Wed. Dana loops in Priya (facilities
director, wasn't on the call) before they decide.
```